**Security review flagged my sandbox file download code**

*An auditor marked the line where I join my folder path with the filename from Claude's code execution tool. It's Anthropic's sandbox, so what's the danger?*

The danger is path traversal: a filename containing directory parts can send the write outside the folder you intended. Always sanitize the names of files downloaded from the Claude API's code execution tool before writing to disk, with `os.path.basename()` in Python or `path.basename()` in TypeScript. Save the files in a dedicated output directory too. In Python:

```python
import os

def output_path(filename):
    safe_name = os.path.basename(filename)
    return os.path.join("claude_outputs", safe_name)
```